Two teammates at a language-learning startup are looking for the same quiz-writing run in the browser. One sees it in the list. The other, who isn't an administrator, sees nothing and suspects that the script failed.

The script probably worked. On a self-hosted Claude Managed Agents server, a session started with the server API key appears only to administrators in the server's console. An administrator watches it by opening the console in a browser, selecting **Sessions**, and then selecting the session.

A terminal offers another view. With `ANTHROPIC_BASE_URL` and `ANTHROPIC_API_KEY` set for the server, pass the session's ID to the `ant` CLI:

```bash
ant beta:sessions connect sesn_011CZkZAtmR3yMPDzynEDxu7
```

The ID above is an example to replace with the real one. The console and this command both show the session's status.